The `stream` method on `anthropic.messages` takes `max_tokens:`, `messages:` and `model:` and delivers a Claude API response over Server-Sent Events (SSE). In the Anthropic Ruby SDK, the object it returns exposes helpers that include accumulation and SDK-specific events. Iterating with `stream.each` yields every streamed item, each of which has a `type`; iterating with `stream.text.each` yields only the text.

```ruby
anthropic = Anthropic::Client.new
stream = anthropic.messages.stream(
  max_tokens: 1024,
  messages: [{role: "user", content: "Hello, Claude"}],
  model: Anthropic::Model::CLAUDE_OPUS_5_6
)

stream.each do |message|
  puts(message.type)
end
```